**Not waiting days for a plan limit to reset in Claude Code**

Under the retry watchdog (`CLAUDE_CODE_RETRY_WATCHDOG`), a request that hits a plan usage limit, like the session or weekly limit, waits for the reset with no cap unless you add one. With a two-hour cap, a request whose reset lies further off fails immediately. If usage credits have room, or the API was unable to check them, Claude Code retries it and fails only when the cap passes without success. The cap is `CLAUDE_CODE_RETRY_WATCHDOG_MAX_USAGE_LIMIT_WAIT_MS`, in milliseconds, available from Claude Code v2.1.301.

```bash
export CLAUDE_CODE_RETRY_WATCHDOG=1
export CLAUDE_CODE_RETRY_WATCHDOG_MAX_USAGE_LIMIT_WAIT_MS=7200000
```